A debugging session with Claude that runs for many turns collects more than questions and answers. Past thinking blocks, where Claude's reasoning before each answer is kept, remain in the Claude API conversation and are counted as input. A developer who wants that context space back has a dedicated Claude Platform feature for it: thinking block clearing.